**Beginner question about the proxy in a Claude Enterprise MCP tunnel stack: where do its errors end up, and does editing a setting take effect by itself?**

Proxy errors, such as `no route for host` or `refused inner TLS handshake`, are written to the proxy's log. Helm installs have one more place to look: a new pod logs its startup errors in its `check` container, so read that container's log when a pod has trouble starting.

As for settings, editing one isn't the last step. After you make the edit, apply the change to your install as well.